`output-300k-2026-03-24` is a beta header for the Message Batches API that raises max output to 300K tokens. It works with Claude Sonnet 4.6, Claude Opus 5.5, Claude Opus 5, Claude Sonnet 5.5, Claude Sonnet 5, Claude Haiku 5.5, Claude Opus 4.8, Claude Opus 4.7 and Claude Opus 4.6. On the synchronous Messages API, Claude Sonnet 4.6 has a 128K-token output limit.